`{ "type": "agent_toolset_20260401" }`, written with no other fields, turns on all eight built-in tools of Claude Managed Agents, and `web_fetch` and `web_search` are among them. The advice is to begin with those two web tools off, which means naming both in `configs`, the list of per-tool overrides:

```json
{
  "type": "agent_toolset_20260401",
  "default_config": { "enabled": true, "permission_policy": { "type": "auto" } },
  "configs": [
    { "name": "web_fetch", "enabled": false },
    { "name": "web_search", "enabled": false }
  ]
}
```